Six rarely used languages (1c, gml, isbl, mathematica, maxima, sqf) lost their syntax highlighting in Claude Code 2.1.251, and dropping them made the binary 2.5 MB smaller. A second figure, about 5 MB, appears in the same release as the improvement to install size, measured on Claude Code's native binary.